**I locked Claude Code down with `managed-mcp.json`, yet a developer still has extra tools that came from a mod they installed. Is my file broken?**

Your file is probably working as designed. When a mod adds tools, Claude Code creates an MCP (Model Context Protocol) server for them, and that server is among those that can still load while `managed-mcp.json` is deployed. The file cuts off servers from `.mcp.json`, `~/.claude.json`, plugins and the `--mcp-config` flag, but it doesn't block the server created for a mod's tools.

To block the tools that your users' mods add, you need a separate step: stop user-installed mods from loading.